**No workspace ID and no error: check for a base URL**

A beta SDK client for Claude Models on Google Cloud (Anthropic managed) normally raises an error when the workspace ID is missing. If it doesn't, a base URL may be set, because that setting removes the requirement. The same value deserves attention in a shell that runs `ant` 1.43.0 or later: it replaces the URL the CLI calls and receives the Google token, as does the `--google-cloud-base-url` flag. When the override is stale, unset `ANTHROPIC_GOOGLE_CLOUD_BASE_URL`.